# Why the advisor's transcript caches well

Prompt caching pays off when consecutive prompts begin with the same content. The advisor tool, a beta Messages API feature in which an executor model consults a higher-intelligence advisor model, produces such prompts on the advisor's side. Whatever the advisor saw on one call, it sees again on the next with a single new segment appended, so the prefix holds steady through the conversation.

Advisor-side caching uses this property and is switched on in the tool definition, shown here in Python:

```python
tools = [
    {
        "type": "advisor_20260301",
        "name": "advisor",
        "model": "claude-opus-5-6",
        "caching": {"type": "ephemeral", "ttl": "5m"},
    }
]
```

Each call now writes a cache entry. The next one reads up to that point and pays only for the new segment, which shows up as non-zero `cache_read_input_tokens` from the second `advisor_message` iteration onward.

The economics follow from the call count. One or two calls in a conversation do not save enough on reads to cover the write. Break-even sits at roughly three calls, and further calls widen the gain. Long agent loops qualify, while short tasks do not.

The choice has to be made at the start. Turning `caching` off and on during a conversation causes cache misses, and every toggle edits `tools`, which can make the next request return a 400 error.

None of this governs the executor's cache, which is an independent layer. There, `advisor_tool_result` is an ordinary cacheable content block, and a `cache_control` breakpoint placed after it hits in a later request.